**Arranging rows in the session list**

To keep an idle Claude Code background session's process alive and hold its row at the top of its group, pin it in agent view (`claude agents`, research preview) with `Ctrl+T`. A new name is set with `Ctrl+R`, and moving a row up or down uses `Shift+↑` or `Shift+↓`. Hiding a whole group's rows means selecting its header and pressing `Enter`, though nothing collapses while a filter is narrowing the list.